Tidying up seemed harmless: an engineer on a museum audio-guide app sorted the agent's instruction folders into categories, and new sessions stopped picking them up. Claude Managed Agents (beta) scans a GitHub repository mounted in a cloud sandbox for skills, which are folders holding a `SKILL.md` file, and it accepts only `.claude/skills/<skill-name>/SKILL.md` at the repository root. Three kinds of location aren't discovered at session start:

- `.claude/skills/tools/code-review/SKILL.md` is nested more than one directory level deep, which is what category folders produce.
- `.claude/skills/SKILL.md` has no skill directory around the file.
- `skills/code-review/SKILL.md` uses a `skills` directory outside `.claude`.

Removing the category level restores discovery, for example by moving the first file to `.claude/skills/code-review/SKILL.md`. The scan runs once per session, at the start, so the engineer then opens a new session to load the moved skills.